**Does Anthropic's sales plugin connect to HubSpot, and what can it do for a rep?**

HubSpot is one of its connectors. The sales plugin in the anthropics/knowledge-work-plugins repository lists nine in all: Slack, HubSpot, Close, Clay, ZoomInfo, Notion, Jira, Fireflies and Microsoft 365. Connectors wire Claude to external tools via MCP servers. As for the work, the sales plugin researches prospects, preps for calls, reviews your pipeline, drafts outreach and builds competitive battlecards. In Claude Code, after adding the marketplace with `claude plugin marketplace add anthropics/knowledge-work-plugins`, you install it with:

```bash
claude plugin install sales@knowledge-work-plugins
```